A contractor has two changes ready for anthropic-sdk-python, an ordinary fix and a hand-written helper for an API feature that hasn't been released. He needs to know where to aim each pull request.

The fix targets the repository's default branch. In the public repository that is `main`; elsewhere its name shouldn't be assumed, and this command shows it:

```sh
gh repo view --json defaultBranchRef
```

The helper goes somewhere else. An unreleased API feature has its own branch, and hand-written work for that feature targets the feature's branch instead of the default one. Because those branches get force-pushed, he rebases by naming both the new base and the SHA of the old one:

```sh
git rebase --onto <new-base> <old-base-sha>
```